A bad audit result shows what is wrong with a prompt, and it does not show what those faults cost. One measured case in a cost-reduction search for a Claude app makes the point. The dated opener forced plan files, a re-read after every edit and a full test suite after every change, and the audit marked its removal as an obvious cost win. The point prediction for the cleaned version was a ~32% cut. When measured, the cleaned opener saved nothing.